**Our collector needs an auth token on every request. How do I have the Claude API send it, and can I look the token up later if I forget it?**

Put it in the `headers` map when you register the OpenTelemetry destination with `POST /v1/organizations/telemetry_destinations`. The Claude API sends those request headers with every delivery to the destination, and the typical use is the collector's authentication header, for example `authorization`:

```json
{
  "endpoint_url": "https://gateway.example.com",
  "workspaces": { "type": "all" },
  "headers": { "authorization": "<your collector credential>" }
}
```

You can't look the token up afterward. The API never returns the header values, and reading the destination shows only `header_names`. Keep your own copy of the credential if you will need it again.